With a new laptop unboxed, a developer of an orchestra's sheet-music rental system needs command-line access to the team's self-hosted Claude Managed Agents server again. The administrator has already registered the login application and added it to the server's settings, so two steps remain for her.

From the top of the extracted archive she logs in, then sets `ANTHROPIC_BASE_URL` to the same URL:

```bash
./cma-server-admin login https://cma.example.com
export ANTHROPIC_BASE_URL=https://cma.example.com
```

The login opens the identity provider's sign-in page in a browser and writes an `ant` CLI profile named `cma-server`. The export points `ant` at the server; without it, `ant` can send requests and their secrets to `api.anthropic.com`.

She keeps one terminal for this server, and any new terminal needs the export again. Claude Code and `docker compose` don't belong in that terminal, because both read the same variable.